**Q: We'd like to create the CA for our Claude Enterprise MCP tunnel ourselves, but nobody here wants to babysit server certificate renewals. Is there a middle ground?**

Yes, the "your own CA" option fits that. You create the certificate authority (CA), and an Owner or Primary Owner adds it in claude.ai. After that, the tunnel stack's setup component issues the server certificate for the proxy and renews it.

Know where the key goes before choosing this: with your own CA alone, the CA key is in the deployment. Also, deploying with `kubectl apply` or Kustomize requires your own server certificate, so this option doesn't cover those methods. Replacing the CA in time for its expiry remains your job.